On a software vendor's help portal, links to outside sites behave unpredictably when the Zoom assistant starts up. The front-end engineer who maintains the portal wants to know which patterns in the page to review.

The Zoom plugin for Claude, a partner-built plugin in Anthropic's knowledge-work-plugins repository, addresses this under "Third-Party Link Behavior" in its virtual-agent web troubleshooting guide. The advice has two parts.

One concerns script loading: avoid fragile `defer` script behavior when startup triggers external links. The warning is conditional and applies to that startup case.

The other concerns how links open: prefer explicit handling for `target="_blank"` and `window.open` flows.

Since startup on this portal does trigger external links, the engineer checks whether it depends on `defer`. He then finds each `target="_blank"` link and `window.open` call involved and writes explicit handling for them.